**Error variants of `paused_reason.error.error` have no documented attributes**

`paused_reason.error.error`, in the `anthropic_beta_deployment` data source of the Anthropic Terraform provider, holds the failed run's error for a paused deployment and has 14 variants. None of those variants lists any nested attributes in its documented schema. `agent_archived_error` and `unknown_error` are two examples: each has a nested schema heading with no attributes beneath it.

```text
paused_reason.error.error.agent_archived_error
paused_reason.error.error.unknown_error
```